**Q: Our team's checks already live in a web service. With Claude Code hooks, do I have to wrap them in a local script, and how does the data get in and out?**

No wrapper is needed, because Claude Code offers an HTTP handler next to the command handler.

A command hook (`type: "command"`) runs a shell command. The script reads the event's JSON input from stdin and reports back through its exit code and stdout.

An HTTP hook (`type: "http"`) sends the event's JSON input to a URL as an HTTP POST request. Your endpoint answers in the response body, using the same JSON output format that command hooks use. So your service reads the event from the request body and returns its result as JSON, where a script would have read stdin and printed to stdout.